A research agent for a patent-search firm runs a search tool, reads the results, and searches again, often for sixty rounds. Early rounds feel quick. Later ones ship a huge request, and the pause before Claude's first token keeps stretching.

Long multi-turn loops like this, whether an agent's tool loop or a long chat, are what message threads are for. Without one, every turn uploads, validates and tokenizes the whole conversation again. A message thread, in beta on the Messages API, keeps the conversation on the server for a short time, so requests stay small and time to first token stays lower and steadier as the conversation grows.

The agent adds `"thread": {"type": "create"}` to its first request, continues from each latest response `id`, and sends the header `message-threads-2026-08-12` every time. Pricing and rate limits don't change.